**The name "merchant agent" makes me think it's only for third-party sellers. We're a single brand with an in-house ops team. Does it apply to us?**

It does. In Claude for commerce, Anthropic's open-source blueprint, the merchant agent is for whoever runs the store. That can be a business's own operations staff, as in your case, or the sellers on a platform.

To do its work, the agent reaches five kinds of systems: analytics, catalog, inventory, pricing, and campaigns. It gets to them through a backend interface of its own, distinct from the one that the customer-facing shopping agent uses. Your team implements that merchant interface over the services you already run.